Purpose, Scope and Process Flow are three sections of the standard operating procedure (SOP) template in the `/process-doc` skill of Anthropic's Operations plugin. Purpose explains why the process exists and what it accomplishes. Scope states what is included and what is excluded. Process Flow is given as an ASCII flowchart or as a step-by-step description.

```markdown
### Purpose
[Why this process exists and what it accomplishes]

### Scope
[What's included and excluded]

### Process Flow
[ASCII flowchart or step-by-step description]
```